When plain instructions give inconsistent results, or when a format, tone, style or subtle convention is hard to put into words, Anthropic suggests showing the model a sample. It recommends trying one sample first, called one-shot prompting, and moving to several, called few-shot prompting, only when the output continues to miss the mark. Anthropic also notes that not every prompt needs them. The guidance appears under "Use examples" in "Best practices for prompt engineering for 2026."